Lifecycle rules differ between the Zoom Contact Center app path and the web embed path, so an Android developer should begin by confirming which channel is targeted and which integration mode is in use. Where a mobile SDK is involved, the native service lifecycle and the listener registration order also need to be verified. The Zoom plugin in Anthropic's knowledge-work-plugins repository makes this the opening check, named "Confirm Integration Surface", of its Contact Center Android preflight runbook.